A smart report in Claude Enterprise, which analyzes how a team uses Claude, offers two tools for working with its results. It can be filtered by subcategory, and it can be downloaded as HTML. The download preserves the drilldowns, the click-through views such as the list of sessions inside a workstream, so they remain intact in the HTML copy.